Setup, in the `quote-build` skill of Anthropic's Claude for Manufacturing plugin, is the one-time cost of preparing a machine for a job, amortized across the quantity. The skill calls it the single most important line for understanding a make-to-order quote, because it is why unit price drops sharply with volume and why quantity breaks exist at all. Setup is shown both as a total and as its per-unit contribution at each quantity, and those two numbers together explain the shape of the price curve to a customer who asks.